**I reused my file-download code for artifacts and the saved "Markdown" has braces and quotes in it. What went wrong?**

You saved a JSON object. In the Claude Enterprise Compliance API, the file content endpoint streams binary data, but the artifact content endpoint returns JSON. Parse it and write out the `content` field, which holds exactly the text of the version you requested. The `title` and `artifact_type` fields describe the artifact.

Check the identifier too. Artifacts are versioned documents, and each entry in an assistant message's `artifacts` array looks like this:

```json
{
  "id": "claude_artifact_01HqRsTuVwXyZa2BcDeFgH4J",
  "version_id": "claude_artifact_version_01KmNpQrSt3UvWxYz5AbCdEfG",
  "title": "Dashboard Requirements Draft",
  "artifact_type": "text/markdown"
}
```

Pass `version_id`, not the stable `id`, because every new version gets its own `version_id`.